# Review Checklist for Changes to commerce-agents

A reviewer of the anthropics/commerce-agents repository, which holds the reference shopping and merchant agents on Claude, can check a change against these rules from its CLAUDE.md.

**Code style**
- The Python is 3.11+, carries type hints, uses `pydantic` schemas, and passes `ruff` and `pytest`.
- Web app code is Next.js and TypeScript.

**Text the model reads**
- A skill description names the class of request it serves and includes no sample utterances.
- A tool description says when the tool applies.
- Examples remain schematic.

**Request construction**
- The static prompt and `tools[]` remain byte-identical from one turn to the next.
- Per-request data travels in a fenced system message that follows the user's message.
- History is append-only.
- The change accounts for the fact that a model before 5.5 gets a different loop, which `docs/deployment.md` covers under "Earlier models".

**Fictional content**
- The change introduces no real company, brand, product or person. ACME, with its lines, is the only company.
- Every brand, prompt, schema and figure is invented for the repository.
- Any real name falls under the exception for deployment and integration targets: the README's "MCP connectors" section, or platform and SDK names in `docs/deployment.md`, the README's deploying section and the platform tests.
- Category photos that come from elsewhere are CC0 and are listed in the `IMAGE-CREDITS.md` beside them.
- Doubtful material has been redesigned, not merely renamed.

**Prose**
- Sentences are plain and declarative, with one term per thing and each fact stated once, naming its module.
- The text contains no history, dates or process narrative.